**`skills/get` during a connector test**

`skills/get` is the MCP Skills extension method that returns the current entry for a skill, and a connector receives it on each load. A developer can trigger it by testing the MCP server as a connector. Add the server to Claude as a custom connector, start a new chat that loads skills, and ask Claude to use the skill. If Claude asks for permission, allow the skill. The server then receives `skills/get`.